**Got an admin tool for Claude Platform on AWS that uploads and removes files, and fills dropdowns with files, skills and models. What goes in its IAM policy?**

Match each call to its action in the `aws-external-anthropic` namespace:

| Call | Action |
| --- | --- |
| `POST /v1/files` | `CreateFile` |
| `DELETE /v1/files/{id}` | `DeleteFile` |
| `GET /v1/files` | `ListFiles` |
| `GET /v1/skills` | `ListSkills` |
| `GET /v1/models` | `ListModels` |
| `GET /v1/models/{id}` | `GetModel` |

The three collection routes behind your dropdowns use plural `List` actions. Include `GetModel` only if the tool also looks up a single model by ID, because `ListModels` authorizes the collection route alone.